Access Transparency on request is unavailable to platform deployments, which are platforms that serve Claude to their own end users. The feature records human access to covered content by Anthropic personnel in the Compliance API Activity Feed. Attaching a customer-managed encryption key can still turn it on for a platform. If the platform offers Enterprise Frontier Safeguards to its customers, separate guidance on when and where Access Transparency turns on applies instead. Platforms should take their use case to their Anthropic account representative.